**Q: We install Claude Code on our SSH hosts from an internal mirror. What did those hosts need before our laptops took Claude Desktop v7.37095.0?**

They needed two new versions. Claude Desktop v7.37095.0 (2026-11-24) bundled Claude Code 2.1.331, and it changed the Claude Code version that SSH hosts need to 2.1.331. The same release changed the SSH helper version that hosts need to `edb2ad3a106edb03d3c0ac4bde42f95ac690d975`.

Administrators who install Claude Code or the SSH helper on hosts themselves, or serve either one from their own mirror, had to add the new versions before computers updated. Until they did, updated computers might not start or reach SSH sessions on those hosts. With your mirror, the order was hosts first and laptops second.